**Identifying the agent, model and environment behind a session**

To tell from a trace which agent a Managed Agents session came from, which model runs its primary thread and which environment it uses, check the span for the create request. The agent's ID and name are in `gen_ai.agent.id` and `gen_ai.agent.name`, the model is in `gen_ai.request.model`, and the environment's ID is in `anthropic.session.environment.id`. A failed request leaves the agent name and model missing from the Anthropic SDK's span. These OpenTelemetry attributes belong to `anthropic.sessions.create`.